Before switching a fleet-maintenance scheduler over to Claude Opus 5.6 (`claude-opus-5-6`), its lead engineer wants a checklist. Her current plan is to replay old requests one by one and note which get rejected, which only finds the problems that her samples happen to contain.

The Claude Opus 5.6 migration guide has a part titled "Request requirements" that answers this directly. It covers the settings that can return a 400 error, such as forced tool use (making the model call a tool), prefill (supplying the start of the model's reply) and sampling parameters (settings that adjust how output is sampled). It lives at https://platform.claude.com/docs/en/models/opus-5-6/migration-guide#request-requirements.

She can also have Claude review the project without changing any files, using this prompt:

```text
/claude-api list what breaks moving to claude-opus-5-6. Don’t edit code.
```